Step 15 of the earnings-analysis skill's workflow, found in Anthropic's anthropics/financial-services repository, is a Quality Checklist that Claude is to verify before the earnings update report is published. Its items fall under five headings: Content, Formatting, Accuracy, Citations and Timeliness. The Citations heading is the one marked "MANDATORY." The checklist opens Phase 5, Quality Check & Delivery, and precedes the delivery step.